Two Model Context Protocol (MCP) contributors share a worry. Hana wrote a proposal about how the community works, and Leo develops an extension. Both think they must wait for the next March or September specification release before their work counts.

SEP-3398, the MCP release cycle proposal accepted 2026-10-14, treats them differently from specification changes. Process and Informational SEPs can take effect after acceptance and completion of their implementation requirements, so Hana's Process SEP need not wait for release day. Extensions retain their own publication lifecycle, which covers Leo. Specification freezes apply to the scope of the specification release being prepared.

One constraint remains for both. Core Maintainer review still follows the scheduled window, which opens 6 months before release and closes at soft freeze, 2.5 months before release.